Two common wishes for a Claude Cowork draft are that it sounds like your own material and that it is quick to check. For structure and voice, place an example you like in the working folder, the folder Claude has access to, and Claude matches it. For review, ask Claude to point out its uncertainty by adding "flag anything you're not confident about" to the prompt.